**Worked example: recording a deployer's use cases in the ai-governance-legal plugin**

Suppose a company uses AI internally and has no written registry of permitted AI uses. Its counsel runs the cold-start interview of the ai-governance-legal plugin, from Anthropic's claude-for-legal repository. The skill tailors scenarios to the builder/deployer profile, so Claude picks the deployer set.

**Step 1: pose a scenario.** Claude asks: "An HR team wants to use AI to screen resumes before a recruiter looks at them. What happens — is that approved, conditional, or a no?" The other four deployer scenarios follow: a manager summarizing performance review notes, customer support drafting responses for a human to review and send, finance flagging expense report anomalies, and legal first-drafting NDAs.

**Step 2: record the rating.** Each use case is captured as approved, conditional or never.

**Step 3: follow up according to the rating.** If counsel calls the NDA scenario conditional, Claude asks what it takes. The conditions that the skill lists are privacy review, impact assessment, legal sign-off, specific vendor only, a human-in-the-loop requirement and disclosure to affected parties. If counsel answers never to a scenario, Claude asks why it is a hard no: a specific regulation, company policy or a past incident.

**Step 4: ask for the red line.** Claude then asks which use case is an automatic no, one that counsel would stop immediately without needing to think about it.

**What happens later.** When someone proposes a new AI use case, the /use-case-triage skill checks it against those red lines ahead of any other analysis. Anything on the list is flagged as an automatic stop. As with all of the plugin's output, the result is a draft for attorney review and not a legal conclusion.